**Q: Our old project channel still has channel managers assigned, plus a few plugins and skills. Could those be what's blocking its removal from Claude Tag?**

They aren't. In the Claude Tag API (beta, Claude Enterprise organizations only), a channel's plugins, skills and channel managers don't stop a removal request, so look at the response for the real cause.

A `400` with `slack_channel_enabled` means that Claude is on, by the channel's own setting or an inherited one. A `400` with no `error_code` means that the channel is a group direct message or has certain settings that an organization owner manages in claude.ai, such as a restricted runner pool. A `503` means that the API couldn't read the settings it needed to check whether Claude is on, and you should send the request again.